The very next call is the point at which a revoked credential stops working for a self-hosted worker in the Claude Managed Agents beta. The timing comes from a check made per request: each time the worker calls in with `ANTHROPIC_ENVIRONMENT_KEY`, its environment service key, revocation is validated. For example, if you revoke the key between two polls of the environment's work queue, the revocation already applies to the second poll. When the reason is a suspected leak, generate the replacement key at once.